`Using agent ... (from ...)` is a line that the claude-quickstarts Slack × Claude Managed Agents bridge prints at startup, and it is the line to check when the bot answers with an old prompt or model. If it reads `from CLAUDE_AGENT_ID`, there is no `claude-lock.json` entry and an ID from `.env` or `.env.local` is in use. Bun loads both files, and an older setup of the bridge wrote IDs there. Run `ant apply agents environments` in the bridge directory, or delete the stale lines.